# Worked example: finding the PHP SDK version that a Managed Agents project needs

A developer is writing a PHP service for Claude Managed Agents and lists its requirements. Each one maps to the release of the Anthropic PHP SDK that introduced it, and the highest version sets the floor.

| Requirement | Added in |
|---|---|
| `url_sources` in the Managed Agents `web_fetch` tool config | 0.55.0 (2026-10-06) |
| `line` on model objects; the `disabled` thinking type and web search and code execution support in model capabilities | 0.55.0 (2026-10-06) |
| Lifecycle stage fields and a filter on `/v1/models` | 0.56.0 (2026-10-07) |
| Workflows, multiagent configuration, thread status filtering | 0.57.0 (2026-10-09) |
| `execution_identity` on agents | 0.58.0 (2026-10-14) |
| `between_tools` thinking type in model capabilities | 0.59.0 (2026-10-15) |
| Session error types `tool_use_limit_reached_error` and `compaction_limit_reached_error` | 1.4.0 (2026-11-02) |

**First pass.** The agent configuration and the model metadata alone need 0.59.0. Handling the two session error types lifts the floor to 1.4.0, the release that also delivered generally available methods for analytics, spend limits and role-based access control (RBAC), plus `user_profile_id` on External Keys and Workspaces.

**Second pass: model names.** The SDK added `claude-haiku-5-5` in 0.56.0 (2026-10-07), together with typed computer and browser toolset tool calls, so that model leaves the floor unchanged. It added `claude-fable-5-2` and `claude-mythos-5-2` in 1.7.0 (2026-11-09).

**Result.** The service requires 1.4.0 if `claude-haiku-5-5` is its newest model, and 1.7.0 if it wants the release that added `claude-fable-5-2` or `claude-mythos-5-2`.